**Q: Half-right answer in the Cookbook RAG eval: pass or fail?**

Fail, when the missing half is critical. In the recorded run of the Claude Cookbook's Retrieval Augmented Generation (RAG) guide (July 2, 2024), Claude 3.5 Sonnet served as judge. It returned `<is_correct>false</is_correct>` when the pipeline's Generated Answer left out a critical piece of the reference Correct Answer.

One question expected two ways to specify API parameters. The Generated Answer gave the first, adding arguments such as `max_tokens` after the prompt and model. It omitted the second, passing an API key for a specific cell with `api_key`, and described a simple prompt call instead. The judge acknowledged the accurate part but marked the whole answer incorrect because of the omission.